**Pairing session transcript: resuming a Claude Managed Agents session in Go**

Two developers are writing resume logic with the Go SDK, whose session calls sit under `client.Beta.Sessions`.

*Priya:* My instinct is to fetch the past events and then subscribe.

*Marek:* Swap them. Call `StreamEvents` first. Once the stream is open it buffers live events, so they queue up while `ListAutoPaging` pages through the past. We don't touch `stream.Next()` until the listing is finished.

*Priya:* Then one event could show up in the history and again on the stream.

*Marek:* That is why we list the history at all. Every ID goes into a set, and we check the iterator's error before moving on.

```go
stream := client.Beta.Sessions.Events.StreamEvents(ctx, session.ID, anthropic.BetaSessionEventStreamParams{})
defer stream.Close()

seenEventIDs := map[string]struct{}{}
history := client.Beta.Sessions.Events.ListAutoPaging(ctx, session.ID, anthropic.BetaSessionEventListParams{})
for history.Next() {
    seenEventIDs[history.Current().ID] = struct{}{}
}
if err := history.Err(); err != nil {
    panic(err)
}
```

*Priya:* And the live loop consults the set before it does anything else?

*Marek:* It skips known IDs, records new ones, and only then switches on the type. After the loop we check `stream.Err()`.

```go
for stream.Next() {
    event := stream.Current()
    if _, seen := seenEventIDs[event.ID]; seen {
        continue
    }
    seenEventIDs[event.ID] = struct{}{}
    switch event.AsAny().(type) {
    // cases per event type
    }
}
if err := stream.Err(); err != nil {
    panic(err)
}
```

*Priya:* One worry. If a tool call paused for our decision before we dropped, its ID is in the set and the live loop skips it.

*Marek:* Good catch. That kind of call is an `ask`, and reconnecting leaves it paused. While reading the history we also look for any `ask` with no confirmation and no result, and we answer it with an allow or a deny, exactly as the ordinary stream loop does.